`role 'system' is not supported on this model` is the message text of a 400 error from the Claude API. Two conditions produce it together. First, the `messages` array of the request holds an entry whose `role` is `"system"`, which is a mid-conversation system message. Second, the model named in the request is not one that supports that feature. Mid-conversation system messages are model-gated, so the same `messages` array can be accepted on a supporting model and rejected with this 400 on a model without support.